**Prompt injection in Claude Managed Agents**

Prompt injection is the steering of an agent by hidden instructions in content that the agent reads. The Claude models supported by Claude Managed Agents (beta), such as `claude-opus-5-5` and `claude-sonnet-5-5`, are inherently resilient to it. Model behavior is not a security control, however. A deployment still needs its security settings, including a small tool set, limited networking and approvals for risky actions, because those settings limit the effect when an injection attempt succeeds.